Three imports are still missing from a birdwatching companion written in Java. Its developer wants Claude to remember each user's sightings, pick from a large set of species tools and check the web for migration reports, and has been hunting through the beta package because the dated class names looked experimental.

All three classes live in the non-beta package of the Anthropic Java SDK, `com.anthropic.models.messages`:

```java
import com.anthropic.models.messages.MemoryTool20250818;
import com.anthropic.models.messages.ToolSearchToolRegex20251119;
import com.anthropic.models.messages.WebSearchTool20260318;
```

They stand for the memory tool, tool search and web search, and requests that use them go through `client.messages()`. One condition applies to the last import: `WebSearchTool20260318` is the variant with dynamic filtering for Claude 4.6 and later models, Fable and Mythos included. Older models, Vertex, and Foundry deployments hosted on Azure use `WebSearchTool20250305` instead.